**The `subscribe` flag in the MCP `resources` capability**

`"subscribe": true` is a declaration that a Model Context Protocol (MCP) server places in its `resources` capability. It states that the server supports update notifications for individual resources, the URI-identified data that it exposes as model context. In protocol version 2026-07-28, clients watch chosen resources through a `subscriptions/listen` request, and the server sends `notifications/resources/updated` on the resulting stream when one of them changes.